spec-review is the skill in the SpecSheriff plugin that covers how to work on the specification with its owners. The process it describes is drafting a node of the specification, showing it and getting it approved, one node at a time. SpecSheriff's Claude marketplace listing says to use it whenever a node is drafted or changed, among other cases.